`messages.stream()`, `messages.count_tokens()` and `beta.messages.stream()` are three helpers in the `anthropic` Python SDK that narrowed what `output_format` accepts. In 0.x each of them took a structured-output schema as a dict. In 1.x a dict or TypedDict in that position raises `TypeError`, and the schema is passed as `output_config={"format": {...}}`. A Pydantic model or class is still accepted as `output_format` on all three.

```python
# 0.x; TypeError on 1.x
client.messages.count_tokens(..., output_format={"type": "json_schema", "schema": schema})

# 1.x
client.messages.count_tokens(..., output_config={"format": {"type": "json_schema", "schema": schema}})
```